**Q: How does Claude Managed Agents decide the `status` of a multiagent session? Does it just mirror the lead agent?**

It doesn't mirror any single agent. In Claude Managed Agents (beta), the session `status` aggregates the activity of all agents, each of which works in its own session thread. Three rules matter:

- One `running` thread is enough to make the whole session `running`.
- A workflow run that is running can hold the session at `running` even during moments when none of the run's threads is working.
- When no thread is working and a thread waits on your client, the session is `idle`.

An `idle` session may therefore be waiting for your client to respond. In the C# and Go SDKs, the field is spelled `Status`.